**Linked billing works for direct-paying Claude organizations only**

With Linked billing, a customer's own Claude organization picks up the cost of Claude API usage inside your product. The feature is in beta and runs through a Claude Platform OAuth app. It accepts a customer whose organization pays Anthropic directly for API usage, by prepaid credits or by invoiced billing. Two groups fall outside it: organizations billed through the AWS, Google Cloud, or Azure marketplace, and organizations that hold only a Claude subscription and have no Claude API access of their own.